**Q: Someone on my team can see all our message batches but gets a 403 when she tries to cancel one. We're on Claude Models on Google Cloud (Anthropic managed). What's going on?**

That pattern matches the Viewer role, `roles/claude.viewer`. Listing batches and changing them use different IAM permissions:

- `messageBatches.list` authorizes `GET /v1/messages/batches` and is held by Admin, User and Viewer.
- `messageBatches.create` authorizes `POST /v1/messages/batches`.
- `messageBatches.cancel` authorizes `POST /v1/messages/batches/{message_batch_id}/cancel`.
- `messageBatches.delete` authorizes `DELETE /v1/messages/batches/{message_batch_id}`.

The last three belong only to Admin (`roles/claude.admin`) and User (`roles/claude.user`) among the predefined roles. Google Cloud returns HTTP 403 when a caller lacks a route's permission, so a Viewer can list batches but can't create, cancel or delete them. Granting her `roles/claude.user` on the Google Cloud project gives her all four permissions.